**Does switching `tool_choice` from `auto` to `any` cost extra tokens on Claude Sonnet 5? How do Opus 4.7, Opus 4.8, Opus 5 and Haiku 5.5 compare?**

On Claude Sonnet 5 it adds 120 tokens per request. The difference lies in the tool use system prompt, which the Claude API adds automatically when a request uses `tools`:

| Model | `auto` or `none` | `any` or `tool` |
| --- | --- | --- |
| Claude Opus 5 | 286 | 406 |
| Claude Haiku 5.5 | 286 | 406 |
| Claude Opus 4.8 | 290 | 410 |
| Claude Sonnet 5 | 354 | 474 |
| Claude Opus 4.7 | 675 | 804 |

Claude Opus 4.7 has the largest prompt of these five. All counts assume at least one tool and exclude your tool definitions.